Six operations cover a Managed Agents memory store in the Anthropic Rust SDK. Two address the collection at `/v1/memory_stores`: POST is `create`, and GET is `list`, which yields `Page<BetaManagedAgentsMemoryStore>`. Three address one store at `/v1/memory_stores/{memory_store_id}`: GET is `retrieve`, POST is `update`, and DELETE is `delete`, which yields `BetaManagedAgentsDeletedMemoryStore`. The sixth, `archive`, is a POST to the store's path followed by `/archive`. Creating, retrieving, updating and archiving all yield a `BetaManagedAgentsMemoryStore`. These beta methods are called on `client.beta().memory_stores()`.

```rust
// params: MemoryStoreArchiveParams
client.beta().memory_stores().archive(params).await // BetaManagedAgentsMemoryStore
```